**Platform coverage in the Adspirer plugin, compared**

The Adspirer Ads Agent plugin in the Claude marketplace lets users manage campaigns on Google Ads, Meta Ads, TikTok Ads and LinkedIn Ads through natural language. The listed coverage differs from one platform to the next.

| Platform | What the plugin covers |
|---|---|
| Google Ads | Search campaigns, Performance Max, asset management, ad extensions |
| LinkedIn Ads | Sponsored content, lead generation forms, audience targeting |
| Meta Ads | Image and carousel campaigns, audience management |
| TikTok Ads | In-feed campaigns, asset validation |

Google Ads has the longest list, with four items. Two of them are campaign types, search campaigns and Performance Max, and the other two are asset management and ad extensions.

LinkedIn Ads has three items. The plugin's LinkedIn tools handle sponsored content and audience targeting, and LinkedIn is the only one of the four platforms for which lead generation forms are named.

Meta Ads support is described by creative format: image campaigns and carousel campaigns, together with audience management. TikTok Ads coverage consists of in-feed campaigns and asset validation.

Two themes cut across the table. Audience features are named for LinkedIn Ads (audience targeting) and Meta Ads (audience management). Asset features are named for Google Ads (asset management) and TikTok Ads (asset validation). The wording differs in each pair, so "management" of assets belongs with Google Ads and "validation" of assets belongs with TikTok Ads.